Three kinds of input have to reach the agent behind a property-management portal: instructions from staff, yes-or-no decisions, and results from the portal's own functions. The C# developer expects to write three separate clients.

One method covers all of them in Claude Managed Agents (beta). Each input is a session event, and `client.Beta.Sessions.Events.Send` takes the session ID and a list of events. A helper typed on `BetaManagedAgentsEventParams` accepts any of the three, and the event types come from the namespace `Anthropic.Models.Beta.Sessions.Events`:

```csharp
using Anthropic.Models.Beta.Sessions.Events;

Task Send(BetaManagedAgentsEventParams e) =>
    client.Beta.Sessions.Events.Send(session.ID, new() { Events = [e] });
```

Pass it a `BetaManagedAgentsUserMessageEventParams` for an instruction, a `BetaManagedAgentsUserToolConfirmationEventParams` for a decision, or a `BetaManagedAgentsUserCustomToolResultEventParams` for a function's result. Methods under `client.Beta` add their beta header themselves.